Farid, a backend developer at a travel startup, loops over his organization's Anthropic API caps in Terraform to see which Claude models each covers. Some rows have no list at all, and a friend at another company gets different names.

Both results are expected from the `models` attribute of an item in the `anthropic_rate_limits` data source, part of the Anthropic Terraform provider (public beta). The attribute lists the model names, including aliases, that the entry's limits apply to. It is `null` when `group.type` is not `"model_group"`, the type for a family of models. Filtering to that type avoids the null rows:

```hcl
data "anthropic_rate_limits" "models" {
  group_type = "model_group"
}

output "covered_models" {
  value = [for item in data.anthropic_rate_limits.models.items : item.models]
}
```

As for the friend's output, the list covers the models an organization has access to, so it can differ between organizations.